A podcast platform moves its internal transcript tools to a managed Kubernetes cluster. The tool server is an ordinary in-cluster Service, yet the proxy refuses it with `IP validation failed: <ip> is not a private address`, which surprises the developer because nothing is public.

The proxy for MCP tunnels on Claude Platform (research preview) dials only RFC1918 addresses by default: `10.0.0.0/8`, `172.16.0.0/12` and `192.168.0.0/16`. Some managed Kubernetes distributions allocate the Service CIDR, the address block for cluster Services, outside those ranges. This command shows whether that applies:

```bash
kubectl get svc kubernetes -n default -o jsonpath='{.spec.clusterIP}'
```

When the returned address lies outside the private ranges, the developer looks up the cluster's Service CIDR and adds it to `upstream.allowed_ips` in the proxy config. That setting replaces the RFC1918 default, so private ranges used by other upstream MCP servers belong in the list too.